**Exercise: triage five workloads for Claude Opus 5.6**

An engineering group wants everything on Claude Opus 5.6. Decide the migration path for each workload, then compare with the answers.

1. An agent built on Claude Managed Agents.
2. A Messages API job on an Opus model older than Claude Opus 4.1.
3. A Messages API chatbot on a Sonnet model older than Claude Sonnet 5.
4. A Claude Opus 4.1 service on a regional endpoint of Claude Models on Google Cloud (Google managed).
5. A Claude Sonnet 5.6 service that names a Sonnet model as its fallback.

**Answers**

1. The Claude Opus 5.6 migration guide handles Messages API code, starting from Claude Opus 5.5, earlier Opus models, or Claude Sonnet 5 or later. Managed Agents has separate steps for moving an agent to a new model; use those.
2. Treat the job as Claude Opus 4.1 and apply that model's changes and checklist.
3. This takes two stages. Follow the Claude Sonnet migration guide first, then continue to Claude Opus 5.6.
4. Regional endpoints do not serve Claude Opus 5.6, so switch to a global or multi-region endpoint; the same applies from Claude Opus 4.6 and 4.5. As with Opus 4.5, expect among other changes always-on thinking and the rejection of thinking budgets, sampling parameters and prefill. Tokens are cheaper, yet the same text can use more of them.
5. Thinking and tool choice settings carry over, and `medium` is the default effort on both models. Replace the Sonnet fallback, and any Sonnet model named as an advisor. Check the data retention requirement, and plan for higher input and output prices.